**Q: Remote session shows up in the Claude Compliance API list, but fetching its messages gives 404. Why?**

Check the session's `status`. Remote sessions, available to Claude Enterprise organizations, have a `status` of `pending`, `active`, `paused`, `archived`, or `failed`. A session is `pending` while it is being provisioned, and it has no transcript during that time. `GET /v1/compliance/apps/sessions/remote/{session_id}/messages` returns 404 for a `pending` session until provisioning completes, so fetch its transcript later.

None of the five status values marks a deleted session. Sessions that have been deleted are never returned, so you won't find them in the list.